Advice from the beta advisor tool in the Claude Messages API arrives readable or encrypted, according to which advisor model the executor consulted. Readable guidance sits in a `text` field and is labeled `advisor_result`. Encrypted guidance sits in `encrypted_content` and is labeled `advisor_redacted_result`. Code tells them apart by checking `content.type` in the `advisor_tool_result` block, as in this `claude-opus-5-6` result:

```json
{
  "type": "advisor_tool_result",
  "tool_use_id": "srvtoolu_abc123",
  "content": {"type": "advisor_redacted_result", "encrypted_content": "EqQBCkYIBRgC..."}
}
```